Someone writing a command-line tool that turns git history into release notes is preparing a minimal build container. The tool has a plain synchronous `main`, and the developer needs to know what to install before calling Claude from Rust.

The Claude API Rust SDK (the `anthropic` crate, in beta) requires Rust 1.94.1 or later and a C compiler, so the container needs both. The SDK is async only, with no blocking client, so Tokio is installed alongside it:

```bash
cargo add anthropic
cargo add tokio --features macros,rt-multi-thread
```

The entry point then becomes `#[tokio::main] async fn main()`. A program that also calls the Admin API needs one more command to turn on that feature:

```bash
cargo add anthropic --features admin
```